The volunteer who maintains a community garden's plant-identification site has one free evening to get Claude running through the garden's AWS account, and she wants the whole checklist before she starts clicking.

Claude Platform on AWS is the Anthropic-operated Claude API with authentication and billing handled through AWS. Getting an account ready takes four phases, in this order:

1. Sign up on the **Claude Platform on AWS** service page in the AWS Console.
2. Complete the Anthropic organization setup, which follows at `platform.claude.com/partner-signup`.
3. Note the workspace ID, which begins with `wrkspc_`.
4. Sign in to the Claude Console, which is reached from the AWS Console through AWS IAM.

Subscribing in AWS is only the first phase. The Anthropic organization is created when she completes the second phase, and the AWS Console prompts her to create a workspace after that.